**Q: "Designed to work with the Claude API" is how Anthropic describes its example remote MCP servers. That wording means they passed some Anthropic approval, doesn't it?**

No, the phrase is not an endorsement. The example remote MCP servers, which provide remote access to services and tools over the MCP protocol, are indeed designed to work with the Claude API. They are also third-party services: Anthropic is not their owner or their operator, and it does not endorse them.

Both statements hold at once, so a place among the examples doesn't settle whether you should use a server. Before connecting one through the MCP connector API, review its security practices and terms, and go ahead only with a server you trust.